**Routing each model version to a chosen deployment**

Suppose an organization runs Claude Code on Amazon Bedrock, Google Cloud's Agent Platform or Microsoft Foundry and wants to control where calls for each model version land, whether for governance, to allocate costs, or to route by region. The destination can be a particular inference profile, a version name or a deployment. An administrator sets this up with `modelOverrides`, the Claude Code settings key that pairs an Anthropic model ID with the provider's ID for that destination.